How much should the blurb for each operation say? Tomás asks this while connecting an AI model to his bike shop's inventory service. His first drafts are either a single word or a long page of notes, and neither seems right.

Anthropic's mcp-builder skill, in the anthropics/skills GitHub repository, is a guide to building MCP (Model Context Protocol) servers, which let LLMs use external services through tools. It lists three things that a tool description should contain: a concise summary of the tool's functionality, descriptions of its parameters, and the return type schema. The skill's design guidance also says that agents benefit from concise tool descriptions.

For a stock lookup tool, Tomás would write a short line on what it does, explain each parameter it takes, and state the schema of what it returns.